After years of running eviction cases, a supervising attorney has his own interview questions and warning signs, and he wants students to use those rather than a standard list. The `/legal-clinic:client-intake` skill in Anthropic's legal-clinic plugin (anthropics/claude-for-legal) tells Claude to check for a supervisor's practice-area guide at this path:

```
~/.claude/plugins/config/claude-for-legal/legal-clinic/guides/<practice-area>.md
```

If a guide exists, Claude is to use its intake questions, red flags and good-fit criteria instead of the generic defaults. Timing matters here. An intake can start before anyone knows which practice area the client's problem falls under, and the guide's path depends on that area. In that case the skill instructs Claude to re-check for the guide after routing, the step that assigns the intake to an area.